Priya runs platform operations at a logistics company. Several admins can change how the company's Claude organization connects to its self-hosted code server, and she tracks those changes in a spreadsheet that people often forget to fill in.

The Compliance API activity feed can replace the spreadsheet. `GET /v1/compliance/activities` records an admin's changes to a GitHub Enterprise (GHE) configuration under three types: `ghe_configuration_created`, `ghe_configuration_updated` and `ghe_configuration_deleted`. Each entry has an `actor`, showing who acted, and a `ghe_configuration_id` string, so Priya can group entries by configuration.

She filters on the three types:

```
GET /v1/compliance/activities?activity_types[]=ghe_configuration_created&activity_types[]=ghe_configuration_updated&activity_types[]=ghe_configuration_deleted
```

A page can hold fewer than `limit` activities while `has_more` is `true`, so her script keeps paging until `has_more` is `false`.